**Q: HIPAA paperwork in the clinical-trial-protocol skill: what does it cover?**

For US studies, Section 10.3 (Confidentiality and Privacy) of Anthropic's clinical-trial-protocol skill in the anthropics/healthcare repository has participants sign a HIPAA Authorization for the use and disclosure of Protected Health Information (PHI).

The authorization covers four things: use of PHI for research, disclosure to the sponsor, disclosure to regulatory authorities, and disclosure for safety reporting.

It also specifies the types of PHI to be used, who may use or disclose it, the purpose, the expiration (or a statement that there is no expiration), and the participant's right to revoke.